A resend of Create a version is the right step in the Claude Platform Plugins API when you have listed the plugin's versions after a failure and none of the newer ones is yours. Send the upload again in that case. One risk remains: if the first attempt is stored after all, the plugin ends up with two identical versions. Space repeated uploads with backoff and stop at a limit that you set.